"Can I just point the key at the workspace we already have?" asks the developer of a genealogy research helper. His Claude Platform workspace holds months of data, and he assumes that connecting the company's AWS key will bring all of it under that key.

That assumption is wrong. With customer-managed encryption keys (CMEK) on AWS KMS, data that already exists stays under Anthropic's key. For that reason, a new workspace is the ideal starting point on Claude Platform. An existing workspace is not ruled out, but its earlier data remains under Anthropic's key rather than his.

Whichever he picks, the workspace has to be one that retains data. He should choose carefully, since attaching a key to a workspace can't be undone: the key can't be removed from the workspace or replaced.